Carmen is a freelance developer who built a scheduling plugin for Claude. It has loaded without complaint throughout her testing, but her submission to Anthropic's directory was blocked, and she never stated the terms under which others may use her work.

The missing piece is a license. A Claude plugin loads without one, but the directory doesn't list a plugin until it has a license. Validation blocks a submission that has neither a `LICENSE` file nor a `license` field.

Either option satisfies the check. Carmen can add a `LICENSE` file to the plugin folder, or set `license` in the manifest at `.claude-plugin/plugin.json`, as in this excerpt:

```json
{
  "license": "MIT"
}
```

Before resubmitting, she should confirm that the plugin also has a README, which the directory requires as well.